Ines, a product manager for a delivery app, sketches screens on paper, photographs them, and emails change requests like "move the blue button, the second one." Engineers then guess at what she meant.

Claude Design covers that whole loop once it is set up for her team. Ines describes the UI and gets a working interactive prototype or mockup. When something is off, she adds inline comments, annotating the design directly on the canvas, and asks Claude to implement the changes. If the feature needs a promotional page, Claude Design also makes microsites and landing pages as polished single-page sites. For the engineers, she exports the design intent for use with Claude Code or with their existing development workflow. The results reflect the company's brand only when the organization's design system is in place.